**My team handles support through a shared inbox. Can Claude look through that, or only my own mail?**

Claude can search it, provided you connected Microsoft 365 with a work or school account and you have delegate access to that mailbox. The Microsoft 365 connector covers shared mailboxes where you have full access, and it also covers folder-level delegation, for example when someone has let you see only the inbox of their mailbox. Search access follows the permissions you already hold in Microsoft 365, so the practical test is Outlook itself: a shared mailbox that you can open there is one Claude can search. A personal Microsoft account, such as Outlook.com, is different and doesn't include shared mailboxes.